# How to prepare a key before attaching it to a Claude Platform workspace

This checklist applies to customer-managed encryption keys (CMEK) on Claude Platform, where your own key wraps the data keys that Anthropic uses to encrypt stored data.

1. **Create the key in a supported key management service (KMS).** The choices are AWS KMS, Google Cloud KMS and Azure Key Vault. Check pricing with the provider, since it might charge for the key.

2. **Put your Anthropic organization ID on the key.** The ID is what ties the key to your organization. Its location varies with the KMS: a key policy condition, a label or a tag. The CMEK setup page for your provider shows which. Claude Platform on AWS works differently, and there the key policy names your AWS account in place of the organization ID.

3. **Turn on audit logging if your provider requires it.** The cloud's audit log can capture every operation Anthropic carries out with the key, and where you must enable it yourself, it is a setup prerequisite. With AWS CloudTrail, expect some entries to show errors that are normal.

4. **Pick a new workspace.** On Claude Platform and Claude Platform on AWS, a key attached before a workspace's first request takes effect with that request. In a workspace that is already in use, the key can need up to a day, and anything written during that wait stays under Anthropic's key. Anthropic recommends a new workspace for this reason.

5. **Click Verify.** Anthropic checks the key at this point, and a key missing the organization ID fails. On Claude Enterprise, the same check happens when you click **Add**.